**Q: So here's a weird one. I hand Claude's browser calls to a thread pool for speed, and sometimes the text gets typed before the field is even clicked. What am I missing?**

The thread pool is the bug. When the browser use tool (`browser_toolset_20260801` on the Claude API) returns several member calls in one turn, they must run sequentially, in the order they appear in `response.content`. Later calls usually depend on earlier ones: in a `left_click`, `type`, `key` batch, the typing relies on the click and the Enter keypress relies on the typing. The response has the same shape as parallel tool use, but these blocks run in order rather than concurrently. Use a plain loop, and stop executing at the first failure while still answering the remaining calls with error results.